**Q: I've run OpenTelemetry for years and tried joining Claude Desktop on third-party (3P) metrics to traces on `trace_id`. Nothing matches. Why?**

The metrics in this export don't carry trace context, so there's no `trace_id` on them to join on. Trace-based correlation covers traces and events only, since events emitted during a span carry its `trace_id` and `span_id`. To connect metrics to a session, use the `session.id` attribute instead.

Keep in mind, when you build queries or dashboards on spans, that trace export (enabled with `otlpTracesEnabled`) uses Claude Code's session-tracing beta. The span structure may change while the feature is in beta.